A report on the Claude workspace behind a theater's box-office assistant looks incomplete. It lists the value the team set on purpose, yet the other ceilings that apply to the workspace are missing.

This is the default behavior of the workspace endpoint of the Rate Limits API: it returns only overrides, meaning values stored on the workspace. Values that the workspace inherits from its organization are left out unless the request passes `include_inherited=true`.

With that parameter, inherited values join the response, and the `source` field on each limit value tells the two kinds apart:

- `{"type": "workspace"}` marks an override stored on the workspace.
- `{"type": "organization"}` marks a value inherited from the organization.

The report can then label each row by `source.type`. The endpoint is part of the Admin API and requires Admin API credentials, such as a Console Admin API key.